**`invalid or revoked admin API key` (401)**

`invalid or revoked admin API key` is the message of a 401 error that a Claude for Government tenant usage key request can return. Tenant usage keys are in beta and read usage and estimated cost across organizations through the Analytics API. Check the key sent in the `x-api-key` header, or create a new one under **Settings > Admin API keys** in the tenant admin portal. The full key is shown only once, at creation.